To remove web search from Cowork tasks and Code tab sessions on managed computers, rather than for the whole organization, name the `WebSearch` tool in the Claude Desktop policy that device management installs. The key for this is `disabledBuiltinTools`, and its list is encoded as a string. Windows takes it under `HKLM\SOFTWARE\Policies\Claude`:

```reg
"disabledBuiltinTools"="[\"WebSearch\"]"
```

On macOS it goes in the `com.anthropic.claudefordesktop` configuration profile:

```xml
<key>disabledBuiltinTools</key>
<string>["WebSearch"]</string>
```

Members must restart Claude Desktop for the change to apply. Check the syntax before deploying, because all built-in tools are switched off if the value isn't readable as a list.